**Questions a network team asks about Inference hooks**

Claude Enterprise organizations that use Inference hooks run an AI security server, an HTTPS service that Anthropic calls for an allow or deny verdict on each governed request. The network team usually owns the path to that server.

*Which addresses do we open the firewall to?*
Allow `160.79.104.0/21` and `153.61.216.0/21`. Both belong to Anthropic's published outbound IP ranges. The inbound ranges, published alongside them, are the wrong list because they don't cover all of these addresses.

*Once the firewall is set, can the application skip signature checks?*
No. Other Anthropic egress traffic leaves from the same blocks, so an allowlist reduces exposure without proving that a request came from Inference hooks.

*Does a slow TLS handshake use up the server's time?*
Yes. The verdict timeout runs across the connection, the TLS handshake, the request and the response. An administrator can set it from 1 to 10,000ms, and it starts at 5,000ms. Tool call frames get the same limit.

*What happens if a connection attempt fails?*
Anthropic waits 100ms and tries one more time. That second attempt draws on the original timeout budget and repeats the `webhook-id` and the signature of the first. A failed connection attempt is the only trigger for a retry, and an exchange in which the server responded is never repeated.

*Can our proxy redirect Anthropic to another host?*
No. A redirect is a non-200 status, which makes it a webhook failure, as are timeouts, unreachable endpoints and response bodies that are oversized or can't be parsed.

*Does such a failure block the user?*
That depends on the organization's failure handling setting, which either blocks the affected request or file or lets it proceed without inspection. The failure itself is never converted into a deny.